**Searching, creating and updating Intapp Celeste records from Claude**

Finding a record, adding a new one and changing an existing one can all be done from Claude for records held across the Intapp Celeste portfolio. A Claude Marketplace listing pairs these three actions with what it calls "secure, compliant retrieval". The integration that carries them out, linking Claude to those products, is the Intapp Celeste connector.